**Monthly Claude API credits in Max, Ultra, and Team subscriptions**

A subscription to Claude Max, Ultra, or Team comes with a monthly allowance for the Claude API. Discounted Team plans are included. The subscriber receives the allowance by linking a Claude Console organization to the plan. The subscriber can then build and run their own applications and agents, and Claude Platform does not ask for a payment method.

The two individual plans carry fixed amounts. Max provides $100 USD a month, and Ultra provides $200 USD a month.

Team plans are calculated per seat. A Standard seat contributes $20 USD and a Premium seat contributes $100 USD. These contributions are not held separately for each member. They are pooled into a single monthly balance, and that balance cannot exceed $500 USD. The discounted Team plans for Nonprofit and Scientists use the same per-seat figures as a regular Team plan.

The credits are valid only on the Claude Platform, where four products draw on them:

- the Claude API
- Claude Managed Agents
- the Claude Agent SDK
- the playground in the Claude Console

A developer on Ultra could therefore spend part of the month's $200 USD trying prompts in the playground and the remainder on an application that calls the Claude API.